**Compose user here. I have two hosts to allow for my self-hosted Claude Managed Agents sandboxes. What do I type to get the egress proxy running?**

Go to the directory that holds `docker-compose.yml`, append two lines to `.env`, and start the stack. For a single host, the commands are:

```bash
echo 'CMA_EGRESS__ALLOWED_HOSTNAMES=api.github.com' >> .env
echo 'COMPOSE_FILE=docker-compose.yml:docker-compose.egress.yml' >> .env
docker compose up --build -d
```

The first line names the hosts that the egress gateway, `cma-egress`, may connect to. Separate several with commas, so your two hosts might read `api.github.com,api.example.com`. Use exact public hostnames, without wildcards. The second line loads the gateway's own Compose file, `docker-compose.egress.yml`. If your shell has a `COMPOSE_FILE` variable, unset it first, because it overrides the value in `.env`.